Connections to apps and services are turned off when a personal Claude account migrates to a Team or Enterprise organization. Each one has to be reconnected from the organization account, so it helps to write down your connected apps before you start. Custom connectors that you added yourself don't move either. You need to add them again in the organization account, and the organization's policy may not allow them.